**What fields come back from the compliance settings endpoint?**

*I'm writing types for a small Claude API client. What shape should I model for the compliance settings response?*

`GET /v1/organizations/compliance_settings`, a beta organization endpoint, returns a `BetaComplianceSettings` object with three fields:

- `type` is always `"compliance_settings"`.
- `state` is a `BetaComplianceSettingsState` that says whether the Compliance API is enabled. Model it as one of two objects: `BetaComplianceSettingsStateEnabled`, whose `type` is `"enabled"`, or `BetaComplianceSettingsStateDisabled`, whose `type` is `"disabled"`.
- `access_transparency` is an optional, read-only `BetaAccessTransparency` object.

Your types should allow `access_transparency` to be absent. It appears only when the request sends `anthropic-beta: efs-2026-10-01` and Access Transparency is available to the organization.